After cloning her team's repository for a used-bookstore search assistant, a developer finds no key or token anywhere in the Python client setup. She can't see how it signs in to Google Cloud.

```python
from anthropic import AnthropicVertex

client = AnthropicVertex(project_id="MY_PROJECT_ID", region="global")
```

The code targets Claude Models on Google Cloud (Google managed), and the Anthropic SDK client for that offering authenticates with Google Cloud's Application Default Credentials. That explains why the constructor here receives only a project ID and a region. To set the credentials up, she might need to run this gcloud CLI command:

```bash
gcloud auth application-default login
```

The credentials must belong to an identity with an IAM role that includes `aiplatform.endpoints.predict`. This route applies to the SDK. cURL requests can instead take a token from `gcloud auth print-access-token`.